**Asset Balances - Archives (TRES Finance report)**

Asset Balances - Archives is a TRES Finance report with the API type `ARCHIVED_BALANCES`, filed under Balance Reports. The report catalog of tres-report-advisor, a skill in the TRES Finance plugin for Claude Code that recommends the right TRES report, gives it four tabs: Fiat Value Summary, Amount Summary By Application, Amount Summary and raw_data, the last holding 36 columns. Among its key columns are Commit Time, Historical Balance (T), Historical Balance ($), Running Balance (T), Running Balance ($), Balance State and Unit Price, where (T) marks token amounts and ($) marks fiat values.